# Case study: an unattended job that reads public price pages

A small team schedules a nightly job in which Claude reads JavaScript-built catalog pages through the browser use tool (`browser_toolset_20260801`). Their executor, the code that performs Claude's calls, runs with nobody watching. Four choices shape the setup.

**Members.** The job only reads, so the team keeps the defaults. `javascript_exec`, `file_upload`, `read_console`, and `read_network` remain absent until enabled, and the first two should be left disabled unless there is a need for them.

**Environment.** Browser and executor run in a dedicated, minimally privileged container that can't touch sensitive filesystems or internal networks. A second tool the job uses is isolated identically. The profile is fresh and stores no credentials. Had a login been unavoidable, the job would have needed a dedicated low-privilege account plus a human to confirm account changes.

**Page reads.** The executor builds reads from the accessibility tree and visible text, not raw DOM source, so hidden text stays away from Claude. Page content travels to the API solely in the tool results the executor returns. The team treats it all as untrusted, along with the tab titles, tab URLs, and download `url`, `path`, and `error` fields in `browser_state` blocks.

**Classifiers.** Returned page text and screenshots are automatically scanned for potential prompt injections, which are page instructions meant to manipulate Claude. A flag steers Claude to verify that the instruction came from the developer before acting. This layer, which adds to the model's training against injections, isn't ideal without a human in the loop, so the team may ask to turn it off at https://support.claude.com/en/. The other three choices stand whichever way they decide.